A task budget gives Claude a target for a whole turn in a Claude API tool loop with thinking. The turn here is the full assistant turn: it covers each tool call and each returned tool result, and ends when Claude delivers its complete response. Such a turn may need many requests. The task budget differs in scope from `max_tokens`, which limits every request separately and so cannot set a target for the turn.